**My HubSpot plan can't schedule social posts. Does Anthropic's social-content-engine skill just stop there?**

It doesn't. The social-content-engine skill belongs to the small-business plugin in Anthropic's knowledge-work-plugins repository, and its worked example covers this case. The example follows a made-up HVAC company, Okonkwo Mechanical, whose owner Ray is on HubSpot Starter. That plan has no social scheduling, so the skill takes what it calls the CSV path: Claude hands over a spreadsheet file, `content-calendar-july.csv`, holding the same dates, captions and images as the approved calendar. Ray can then import it into Buffer or Later. Claude's wording in the example is: "Your HubSpot plan doesn't include social scheduling, so here's a CSV you can import into Buffer or Later."